# Worked example: a daily gas rollup in TRES Finance

Suppose a user of the TRES Finance plugin for Claude Code has approved a rollup rule, which merges repetitive sub-transactions into one entry per interval, for the ETH fees that one wallet pays. The tres-rollup-rules skill gives this entry for the `createSubTransactionRollupRules` mutation:

```json
{
  "name": "ETH outflow gas — wallet-1 (daily)",
  "interval": "DAY",
  "createdBy": "AI",
  "rule": {
    "internalAccountId": 123,
    "assetId": "ethereum_native",
    "platform": "ETHEREUM",
    "balanceFactor": "OUTFLOW",
    "fees": "ONLY",
    "methodIds": ["0x573ade81"]
  }
}
```

Every key is camelCase. `name`, `interval` and `createdBy` sit at the top level, and the matching criteria sit in the nested `rule` object, where `internalAccountId` is an integer identifying the wallet.

The `assetId` is an asset key, built as `<platform_lowercase>_<identifier>`. ETH on Ethereum is a native token, so its key is `ethereum_native`. An ERC-20 token uses its address instead: USDC is `ethereum_0xa0b86991c6218b36c1d19d4a2e9eb0ce3606eb48`. A key can be looked up with the query `asset(key_In: [...])`.

`fees: ONLY` claims only the fee sub-transactions, both GAS and FEE. The entry has no `subtxType`, because adding `subtxType: GAS` would be redundant and would wrongly drop the FEE sub-transactions. The two other settings are `INCLUDE` (transactions plus their fees) and `EXCLUDE` (transactions without fees).

What is missing matters too. With no `startDate` or `endDate` the rule is open-ended, and the skill tells Claude to leave both out unless the user wants the rule bounded. Unused optional filters are omitted from `rule`, not sent as `null`. `createdBy: "AI"` is always set so that the audit trail attributes the rule to AI.